An esports organizer runs an agent for every tournament bracket. All of them need the official rulebook, and each also jots down its own scheduling decisions. With everything in a single pile of notes, one bracket's jottings end up mixed into the rules that all the others read.

Claude Managed Agents lets a session attach several memory stores (beta collections of text documents that persist between sessions), up to 8. That allows memory to be divided by owner and by access rule. The rulebook goes into one read-only store used by many sessions, and each session writes to a separate store of its own. In Python:

```python
session = client.beta.sessions.create(
    agent=agent.id,
    environment_id=environment.id,
    resources=[
        {"type": "memory_store", "memory_store_id": rulebook.id, "access": "read_only"},
        {"type": "memory_store", "memory_store_id": bracket.id, "access": "read_write"},
    ],
)
```

The same split suits standards, conventions and domain knowledge.